**Does `ant beta:sessions connect` start a new session if I give it an agent?**

No, it attaches to a Managed Agents session that already exists, and the argument is the session's ID. Creating one is the job of `ant beta:sessions create`.

```sh
ant beta:sessions connect sesn_011CZkZAtmR3yMPDzynEDxu7
```

After attaching, the `ant` CLI loads the transcript so far and keeps following the session as new activity arrives. You can also step in by sending a message, interrupting the agent, or allowing or denying a tool call that is waiting for approval. The exception is a session that is `terminated` or archived: you can still connect and read it, but the view is read-only.